**How to Check Ports and Webhook Paths in a Zoom Rivet App**

These steps follow the Rivet SDK skill in the Zoom plugin for Claude, a partner-built plugin in anthropics/knowledge-work-plugins. They apply when you have started from one of Zoom's Rivet sample repositories and need to confirm where webhook callbacks, Zoom's event deliveries to your app, should go.

1. **List the modules your app runs.** The skill's sample validation found that samples with several modules give every module a port of its own. Write down the port for each module separately.

2. **Do not take the port from the README alone.** The skill warns that commands in some sample READMEs imply a single port, while the module receivers may actually use `base+1` (the base port plus one) or per-module ports. Confirm which port each module's receiver, the server that `client.start()` bootstraps, really uses.

3. **Check the end of the callback URL.** Webhook callbacks require this endpoint suffix:

   ```
   /zoom/events
   ```

4. **Pair each endpoint with its module.** With one port per module, the callback for a module needs that module's port as well as the required suffix.

5. **Consult the skill for the surrounding details.** As a result of validating the samples, the skill incorporated material on multi-module port segregation and webhook endpoint mapping, which covers steps 1 through 4. It also added distinct auth patterns by module, along with operational gotchas for ngrok and for OAuth install that were drawn from the samples.